**Who gets into a brand-new Claude Platform workspace automatically?**

*I just created one and haven't added anybody. I figured it's either empty or open to the whole organization. Which is it?*

Neither. Access depends on each person's organization role:

- **Organization admins** automatically get the Workspace Admin role in all workspaces, including your new one.
- **Organization billing members** automatically get the Workspace Billing role.
- **Organization users and developers** get no automatic access and must be manually added to each workspace you create.

So your admins and billing members are already covered, and the users and developers who'll work there still need adding. The default workspace differs: it has no member list of its own, because access to it follows each member's organization role.